**`BetaSkillVersion` in the Anthropic Ruby SDK**

`Anthropic::Beta::Skills::BetaSkillVersion` is the class for a version of a Skill in the beta Skills resource of the Anthropic Ruby SDK. It arrived in version 1.67.0 (2026-08-27) alongside `BetaDeletedSkillVersion`, and the pair replaced the earlier `Version*Response` classes. A `BetaSkillVersion` is addressed by its `id`, which has the form `skver_…`. The same release removed the `version` attribute that held a Unix timestamp.

```ruby
Anthropic::Beta::Skills::BetaSkillVersion         # addressed by its skver_… id
Anthropic::Beta::Skills::BetaDeletedSkillVersion
```